Picture an administrator who knows a certain workspace belongs to the company's Slack Enterprise Grid but can't find it on any page of API results. One explanation is that the workspace isn't set up, and claude.ai is where to check for it. List Slack Workspaces, in the beta Claude Tag API for Claude Enterprise organizations only, doesn't include Grid workspaces in that state, so it can't be relied on to show all of them.